A missing or empty data file halts an S&P Global earnings preview: Claude must tell the user which file failed and must not build the HTML report on missing data. When all 11 intermediate files have been read, Claude prints each one with its line or row count, ending like this:

```
11. calculations.csv       ✓ loaded ([N] rows)

All intermediate data files loaded successfully.
Generating report using file data as the single source of truth.
---
```

The `earnings-preview-single` skill heads this Phase 7 message "DATA FILE VERIFICATION".